**I can't find a published tool overhead number for the Claude model I'm using. How do I estimate what a request with tools will consume?**

Use token counting on the Claude API. It estimates a request's input tokens, and the estimate includes the request's tools.

The published overhead numbers describe the tool use system prompt, a special system prompt the API includes automatically when you use `tools`. They exist for many models, such as 285 tokens on Claude Opus 5.6 with `tool_choice` set to `auto`, but not for every model. Token counting also works for models with no listed figure, so you can get an input token estimate for your request without borrowing another model's number.